**The bucket passed activation, yet attaching it is refused. Could the block be on our organization instead of the bucket?**

It can be, and `error.details.error_code` tells you. When you attach a customer-owned bucket to a workspace through the Admin API under Enterprise Frontier Safeguards (EFS, in beta), two codes concern permission or policy.

`approval_required` means your organization lacks Anthropic's approval to turn off Anthropic Human Review, which EFS needs off.

`workspace_policy_violation` means your own organization's policy refuses the request. One example is a policy that requires Anthropic Human Review.

The first is a missing approval from Anthropic, and the second is a refusal from your organization's policy. A request that fails with either code changes nothing, unless the `message` lists changes that were saved.